Priya runs a small bakery that takes most of its cake orders through WhatsApp, and she already handles those chats in a business platform. She wonders whether Claude can help her make sense of all those conversations without her copying them out by hand. The platform she uses is LetsBot, a WhatsApp Business management platform, and it has an entry in the Claude marketplace as a connector, meaning an add-on that links Claude to an outside service. The listing sums itself up with the tagline "Manage your Letsbot conversations and get smart reports." To start, she opens the LetsBot page in the Claude marketplace and selects "Add to Claude," which opens in a new tab.